The Meeting SDK Android Guide, part of the partner-built Zoom plugin for Claude in the GitHub repository anthropics/knowledge-work-plugins, recommends integrating the Zoom Meeting SDK on Android in five ordered steps:

1. Initialize and authenticate the SDK.
2. Get a first successful join in the default UI.
3. Add feature flags/settings and error handling.
4. Move to custom UI only for required UX control.
5. Add observability for meeting status and SDK callback failures.